**Quick one: in Claude Managed Agents, is an event's type a flat word like "message", or is there a prefix I can group on?**

There is a prefix. Event types received from a Managed Agents session use dot notation, with the namespace before the first dot. `agent.*` covers what the agent says and does (`agent.message`, `agent.tool_use`), `session.*` covers session and thread state (`session.status_idle`, `session.thread_created`), `span.*` covers model inference and outcome grading (`span.model_request_start`), and `workflow_run.*` covers workflow runs (`workflow_run.created`). Splitting `type` on the first dot therefore gives you a grouping key.

Two cases need extra handling. Events you sent come back on the stream under `user.*`, and the stream-only preview events `event_start` and `event_delta` do not follow the dotted convention.